**How to Build the Objectives and Endpoints Table with the clinical-trial-protocol Skill**

The clinical-trial-protocol skill, part of Anthropic's anthropics/healthcare repository, has Claude write a protocol's Objectives and Endpoints as a table of about 50 lines during Step 2. An objective says what the trial sets out to learn, and an endpoint is the measurement that answers it.

1. **Set up three columns:** Objective, Endpoint and Justification.
2. **Write one primary row.** Phrase the objective as a clear hypothesis. Choose an endpoint that is specific, measurable, clinically meaningful and regulatory-acceptable. Defend it with similar trials, FDA guidance gathered in the Step 1 research and clinical meaningfulness. With the skill's own sample wording, the row takes this shape:

| Objective | Endpoint | Justification |
|---|---|---|
| To evaluate the efficacy of [intervention] compared to [control] in [population] | Mean change from baseline in [measure] at Week 24 | Similar trials, FDA guidance from Step 1, clinical meaningfulness |

3. **Add 2-4 secondary rows.** Each states its objective, defines the endpoint together with its timing and justifies the choice. The skill's examples are safety, additional efficacy measures, quality of life and biomarkers.
4. **Add 1-3 exploratory rows if they apply.** Mechanistic biomarkers, sub-group analyses and correlative studies belong here. Label each one clearly as exploratory, which means hypothesis-generating and not powered.
5. **Keep the content identical elsewhere.** These objectives and endpoints must match exactly those in the Synopsis table and in the Statistical Analysis section, which the skill generates later, in Step 4.

The finished table remains preliminary. The skill's README says that generated protocols do not substitute for professional biostatistician review.